**Why are the prompts missing from the traces?**

Yusuf debugs an agent using trace data in his team's observability tool. He sees spans but no message text, and wonders how the export was first set up.

Anthropic's Compliance API feed (`GET /v1/compliance/activities`) logs `platform_telemetry_destination_created` when a telemetry destination is registered. Its optional `traces` object holds the settings for traces:

```json
"traces": {
  "enabled": true,
  "content_mode": "metadata_only"
}
```

`enabled` says whether the destination receives traces. `content_mode` says what exported spans contain: `"metadata_only"`, or `"content"` when they also carry message and tool content. Yusuf's destination was registered as `"metadata_only"`, which fits what he sees. The optional `max_content_bytes` is the most bytes of content that one exported span keeps. It is omitted when the destination sets no bound, and then only Anthropic's maximum applies.